**Qualified zero data retention and the schema cache**

Claude structured outputs, the feature that makes Claude's response follow a JSON schema sent with the request, carry a zero data retention (ZDR) eligibility of "qualified". Under these terms, prompts and Claude's outputs are not stored. The JSON schema is the only item cached, and it is kept for up to 24 hours since its last use. Restrictions apply to Covered Models. Strict tool use, enabled with `strict: true` on a tool, falls under the same terms because it uses the same grammar pipeline.